**Q: My Claude artifact asks for approval every single time it uses one of our Slack tools. I thought approval was a one-time thing?**

Usually it is. The first time an artifact needs a connected app, Claude shows which apps and tools it will use and asks you to approve them. You can turn individual tools off, and your choice carries over to later uses of that artifact.

Repeated prompts happen when your organization has set a tool to "Needs approval." In that case you're asked each time an artifact uses the tool, unless "Always allow" is offered and you choose it. App connections for artifacts are available on Pro, Max, Ultra, Team, and Enterprise plans, on Claude on web and desktop.